`Prompt from an external link` is the warning line that Claude Code shows when a session opens from a deep link, a `claude-cli://` URL that can pre-fill the prompt. The line appears below the input box as the session opens. It remains on screen until the user either sends the prompt or clears it.